Ji-ho has just deployed a server change so that people can launch his inventory dashboard in Claude without asking for it. Before telling the warehouse staff, he wants to see for himself that it worked.

His change marked a tool as a global entry point, the mark that lets Claude list a remote connector's MCP App on the Artifacts page. Testing it takes two steps. First he refreshes the connector's tools list: at claude.ai/customize/connectors/yours he selects the connector, opens the three-dot menu and clicks **Refresh tools list**. Then he opens the Artifacts page (claude.ai/artifacts) in Claude on the web.

A listed app appears either as its own tile or in the page's **New** menu, so he checks both. His account needs the unified Claude experience and an organization with access, and the connector must be Verified or custom.